A developer at a logistics firm has been asked to build a chatbot for the company's Zoom chat that reacts to commands and button clicks, and she wants a written explanation of how Zoom notifies her server. The Zoom plugin covers this. It is a partner-built Claude plugin for planning, building and debugging Zoom integrations, kept under `partner-built/zoom-plugin` in the GitHub repository anthropics/knowledge-work-plugins. Its team-chat skill includes a guide titled "Webhook Architecture" at `skills/team-chat/concepts/webhooks.md`, on understanding and implementing Zoom Team Chat webhooks for interactive chatbots. A webhook is an HTTP POST request that Zoom sends to the bot's server when an event occurs. The guide takes her through setup, the event types, the request headers and body, signature verification, a basic handler and the handlers for individual events.